**Can I opt our one Amazon Bedrock account in to ZDR and then pick which end customers get it?**

No. Opting an AWS account in to zero data retention (ZDR) for end customers covers everything that account sends to the models in AWS's program. Your company's own usage and the traffic of end customers who aren't eligible therefore belong in a separate AWS account, and that second account must stay out of the opt-in.

Also don't assume that the model lists match. AWS's program might leave out some models that your terms with Anthropic cover, so check the models you use during setup, before you set the account's retention mode.